**Will blocking claude.ai break app updates?**

*MDM-managed Claude Desktop, third-party provider. Blocking claude.ai and api.anthropic.com soon. Updates affected?*

By default they are. When Claude Desktop on 3P (the desktop app on a third-party inference provider) is managed with MDM or a bootstrap server, it reads its update feed from claude.ai and api.anthropic.com. Before you block those hosts, pick one of two routes:

- Set `updateViaUpdatesHost` to `true` and allow releases.claude.com on your network.
- Turn off auto-update and distribute new versions of the app yourself.

Make the change first and block afterward. This advice is for MDM and bootstrap server deployments; organizations that use the Enterprise Admin Console shouldn't block claude.ai or api.anthropic.com in the first place.